`@anthropic-ai/sdk` is the npm package that contains the Anthropic TypeScript SDK. Once installed, it gives a program access to the Claude API, and it serves JavaScript code as well as TypeScript code. Add it to a project with this command:

```bash
npm install @anthropic-ai/sdk
```

For projects written in TypeScript, the SDK supports TypeScript version 5.0 and every later version.